**How to set up a weekly rotation through the PagerDuty REST API**

These steps follow the endpoint reference in the `pagerduty-api` skill of Anthropic's claude-tag-plugins repository. Values in angle brackets are placeholders.

1. Draft the schedule. A schedule has a `type`, a `name`, a `time_zone` and one or more `schedule_layers`. Each layer holds `start`, `rotation_virtual_start`, `rotation_turn_length_seconds` and the `users` who rotate. A turn length of 604800 seconds is one week.

```json
{"schedule":{"type":"schedule","name":"<name>","time_zone":"<zone>",
 "schedule_layers":[{"start":"<start>","rotation_virtual_start":"<start>",
  "rotation_turn_length_seconds":604800,
  "users":[{"user":{"id":"<user id>","type":"user_reference"}}]}]}}
```

2. Check the rotation first. `POST /schedules/preview` dry-runs a schedule definition and shows the rendered rotation without creating anything.

3. Create the schedule with `POST /schedules`.

4. Build an escalation policy, the ordered set of rules that says who is notified, and point a rule at the new schedule. Send this to `POST /escalation_policies`:

```json
{"escalation_policy":{"type":"escalation_policy","name":"<name>","num_loops":2,
 "escalation_rules":[{"escalation_delay_in_minutes":10,
  "targets":[{"id":"<schedule id>","type":"schedule_reference"}]}]}}
```

A target can name a person instead, by setting its `type` to `user_reference`. To review the result, call `GET /escalation_policies/{id}`; the same path accepts `PUT` and `DELETE`. The list endpoint, `GET /escalation_policies`, filters by `query`, `user_ids[]` and `team_ids[]`, orders by `sort_by`, and can include `services`, `teams` or `targets`.

5. Attach the policy to a team with `PUT /teams/{id}/escalation_policies/{eid}`. A `DELETE` on that path dissociates it again.

6. Confirm team membership with `GET /teams/{id}/members`, which lists members with their role. Anyone missing can be added with `PUT /teams/{id}/users/{uid}` and a body such as `{"role":"responder"}`; the other roles are `manager` and `observer`, and `DELETE` on the same path removes a member.